`/launch-your-agent` triggers the skill of the same name for testing in Claude Code, from either the project copy or the installed copy, and `/wrap-up` runs the close-out. CLAUDE.md in the anthropics/launch-your-agent repository says to run tests inside this folder:

```
test-runs/run-NN/
```

It is gitignored scratch space and safe to delete. Working there keeps the generated `./my-agent/` folder from polluting the repo root.